Tomasz, a DevOps engineer, wants Claude Code to keep retrying a task unattended. He assumes he must write a shell script that relaunches it again and again.

With the Ralph Loop plugin from Anthropic's `claude-plugins-official` repository, he needs no external bash loop, because the loop happens inside his current session. The plugin uses a Stop hook, a script that intercepts Claude's attempts to exit, stored in `hooks/stop-hook.sh`. Tomasz runs one command, once:

```bash
/ralph-loop "Your task description" --completion-promise "DONE"
```

Claude Code then works on the task and tries to exit. The Stop hook blocks the exit and feeds the same prompt back, and this repeats until completion. The `--completion-promise` value is the phrase that signals the task is finished. The README also recommends adding `--max-iterations` as a safety limit.